A radio station's website has two Claude jobs under review. One tags each song request by genre and was timed at `low` effort, where it still lags behind the live feed. The other is an old playlist-blurb script, written and tested when Claude gave answers with no reasoning first, and nobody can retest it until next quarter.

These match the two cases where turning off thinking on Claude's Messages API makes sense. The first is a short task that has been measured as still too slow at `low` effort. The second is code built and tested with no thinking, until it can be tested again.

For both jobs the developer sets `thinking.type` to the value the model accepts: `"disabled"` on Claude Haiku 5.5, or `"between_tools"` on Claude Sonnet 5.5, at `high` effort or lower. Many models accept neither, and quality drops on tasks with several steps.